**Q: Motif analysis after nf-core/atacseq: what's the command?**

The bio-research plugin's reference for nf-core/atacseq 2.1.2 lists one command for motif analysis, under its downstream analysis steps:

```bash
findMotifsGenome.pl consensus_peaks.bed hg38 motifs/ -size 200
```

It runs `findMotifsGenome.pl` on `consensus_peaks.bed`, followed by the arguments `hg38`, `motifs/` and `-size 200`. The input file contains the consensus peaks, meaning the peaks merged across replicates. nf-core/atacseq writes that file to `macs2/narrowPeak/consensus/` inside the results folder, so adjust the path in the command if you are working from another directory.